**`workspace.current_dir` in the multi-line Claude Code status line example**

`workspace.current_dir` gives a status line script the current directory, as part of the session JSON that Claude Code sends on stdin. The status line is the script-driven bar at the bottom of Claude Code. The multi-line example displays only the folder name from this field. Bash trims it with `${DIR##*/}`, Python with `os.path.basename`, and Node.js with `path.basename`.

```bash
DIR=$(echo "$input" | jq -r '.workspace.current_dir')
echo "📁 ${DIR##*/}"
```